**From `x-mcp-header` to `Mcp-Param-Region`**

In the MCP Events extension proposal (SEP-3415, created 2026-10-05), `"x-mcp-header": "Region"` on a property of an event type's `inputSchema` tells a Streamable HTTP client to mirror that argument into a header named `Mcp-Param-Region`. The descriptor looks like this:

```jsonc
"inputSchema": {
  "type": "object",
  "properties": {
    "region": { "type": "string", "x-mcp-header": "Region" },
    "severity": { "type": "string" }
  }
}
```

Polling `incident.created` with the region argument `us-west1` then produces the request below. The unannotated `severity` property gets no header.

```http
POST /mcp HTTP/1.1
Mcp-Method: events/poll
Mcp-Name: incident.created
Mcp-Param-Region: us-west1
```